**Validation code and unsigned thinking**

A check that expects every piece of Claude's thinking output to be signed will misfire on turns that pause midway. On a request with the Resumable Messages beta enabled, a turn on a supported model such as `claude-opus-5-6` can stop while its thinking is only partly written. That partial content comes without a signature, and one is delivered only once the block is complete. Code that looks for the signature should therefore expect it on complete `thinking` blocks and not on incomplete ones.